A procurement analyst is comparing AI vendors and wants to know what a big customer actually did with one of them, since when, and why it picked that supplier.

Rakuten's use of Claude gives her a documented case. According to Anthropic's July 2026 article on the company, Rakuten had used Claude since March 2025 in three ways. It sped up software development with Claude Code, it stood up agents across its business functions, and it powered AI features for millions of customers.

The reasons for the choice come from Yusuke Kaji, Rakuten's General Manager of AI for Business. He said Rakuten chose to partner with Anthropic for its enterprise focus, its leadership, and its product taste. In her comparison notes, the analyst can record March 2025 as the start date and attribute those three selection criteria to Kaji.